Amara administers Claude Platform access for a marketing agency that keeps its projects in several workspaces. Her team has been typing project names into key names to remember where each key belongs, and the labels have drifted out of date.

The Admin API's Retrieve API Key endpoint offers a better source than the label. Called as `GET /v1/organizations/api_keys/{api_key_id}` with an Admin API key, it returns information about one key, and the example response includes a `scope` object:

```json
{
  "scope": {
    "type": "workspace",
    "workspace_id": "wrkspc_01AbCdEfGhJkLmNpQrStUvWx"
  }
}
```

In this example `scope.type` is `"workspace"` and `scope.workspace_id`, which starts with `wrkspc_`, ties the key to a particular workspace. Amara's script can check that `type` is `"workspace"`, read the ID, and group the keys she looks up by that value.